**Q: How does my MCP client find out over HTTP that the server's tool list changed? Will progress updates show up in the same place?**

On Streamable HTTP in revision 2026-07-28 of the Model Context Protocol (MCP), send a `subscriptions/listen` request. The server's response is a Server-Sent Events (SSE) stream that stays open and delivers the change notifications your client opted in to, such as `notifications/tools/list_changed` or `notifications/resources/updated`.

Progress updates arrive elsewhere. Request-scoped notifications like `notifications/progress` and `notifications/message` are not delivered on the listen stream. They flow only on the response stream of the request they relate to, so progress for a `tools/call` comes on that call's own stream.